Debug lines that Claude Code writes once start-up is over can seem to be missing in VS Code. Since the November 30, 2026 release, version 2.1.333, the Claude Code extension has shown them at a single log level. Setting the log level to Debug is what makes those lines visible in the extension's output log.